**Q: I assumed the list of trusted link domains for an MCP App goes somewhere in my server code. Where do I actually declare it for Claude?**

It belongs in your Connectors Directory listing. The listing has an **Allowed link URIs** field, and you fill it in when you submit the connector or when you update the listing. Destinations entered there can skip the **Open external link** confirmation modal that Claude normally shows when your MCP App sends a `ui/open-link` request, provided the request follows a real user gesture. Each entry is an HTTPS origin or a custom URI scheme. Web destinations added since your last published directory update continue to show the modal.